**Raised the user's limit, but they're still blocked**

*I'm an admin on our Claude apps gateway. Someone clicked Request more in Claude Desktop, I raised their personal limit, and nothing changed. What did I miss?*

The request may have been about the group's shared budget. In Claude Desktop 20.12914.0 or later, a user can click **Request more** when the shared budget of their group is used up, as long as the gateway's version supports that.

Admins need 20.12914.0 or later as well. An earlier version presents such a request as one for the user's own limit, and raising that limit doesn't help when the group's budget is what ran out. Update your own app, then raise the group's budget if that's what the request is for.